**`email_verified` disappeared after a token refresh in our Claude sign-in integration. Does that mean the user's address lost its verified status?**

It doesn't mean that, and it doesn't mean the opposite either. In signing in with Claude, which is in beta, ID tokens from a refresh never include `email_verified`, so the missing claim tells you nothing about whether the address is verified. The rule "treat an absent claim as unverified" is for the ID token issued at sign-in.

What a refresh does give you is the address itself. If the refresh's scopes include `email`, the `email` claim holds the current address on the person's Claude account, which can differ from the one you saw at sign-in. To decide how far to trust it, compare it with the address and verification result that you stored at the last sign-in.